**What to change for `cmek_key_network_blocked`**

`cmek_key_network_blocked` asks for a change to network rules, and the customer-managed encryption key (CMEK) itself might be healthy. The 400 error means that network access controls on your key management service, for example a KMS firewall or IP allowlist, blocked Anthropic's request. Allow Anthropic's published IP addresses in those rules. When your configuration already looks correct and Claude Platform requests still return the error, contact Anthropic support.